`INC-2024.md` is a file in the GitHub repository anthropics/oncall-kit, stored at `test-fixtures/corpus/threads/INC-2024.md` as part of a test-fixture corpus of incident threads. Its heading carries the label "FICTIONAL — test fixture" and the date 2026-05-28. The file is written like a chat transcript: a bot posts that the `runner-orphans` alert is firing, a responder named Priya Shah investigates, names the root cause as "orphaned agents accumulating slowly", reports the fix, and resolves the incident once metrics return to baseline. None of it records a real incident.